**Annotated TypeScript: one triage function for two entry points**

An app using Claude Platform OAuth linked billing (beta) can meet `user_profile_already_linked` in two places. If the person returns to the app, the redirect URI receives `error=user_profile_already_linked` with the app's `state` value. If the conflicting connection (the record tying a customer's Claude organization to a user profile) was made after the approval, the code exchange at the token endpoint returns it. Both paths can share one function:

```typescript
function triage(error: string, description: string): string {
  if (error !== "user_profile_already_linked") return "other";
  if (description.startsWith("This organization already has an active connection")) {
    return "search-customer-profiles";
  }
  if (description.startsWith("This user profile already has an active connection")) {
    return "ask-stay-or-move";
  }
  return "other";
}

function onRedirect(url: URL): string {
  // Check the state value first.
  return triage(
    url.searchParams.get("error") ?? "",
    url.searchParams.get("error_description") ?? "",
  );
}
```

The returned labels are the app's own. The code-exchange path passes its error and description to `triage` too.

The label `search-customer-profiles` calls for a person. When this conflict arrives on the redirect, `auth.claude.com` has already asked the approver to contact the developer with the error code, so support should expect a message. A staff member checks platform.claude.com/customers/user-profiles for another of the customer's profiles marked **Linked**. Anthropic doesn't reveal which organization a profile is linked to, so the customer has to confirm that it is theirs. The developer then bills through that profile, or unlinks it and sends the customer to approve again with the refused one.

When the search finds nothing linked for this customer, the approver might have picked an organization belonging to another of the developer's customers. They should approve again and check which organization they select.